Text that breaks off before it is finished still arrives as a successful Claude Messages API response, so the way to detect it is the `stop_reason` field. If the request's token limit caused the cutoff, that field holds `"max_tokens"`. A further request can continue the output, or a higher limit can be used. With Resumable Messages, a beta feature, enabled on the request, use the Resumable Messages procedure for this case. A Python SDK check:

```python
client = anthropic.Anthropic()
response = client.messages.create(
    model="claude-opus-5-6",
    max_tokens=10,
    messages=[{"role": "user", "content": "Describe the water cycle"}],
)

truncated = response.stop_reason == "max_tokens"
```